"What exactly should these users be allowed to do in AWS?" asks the identity administrator at a game studio, who has been told to prepare access for artists and programmers using Claude Desktop on 3P, the app running on a third-party inference provider.

The answer is an IAM Identity Center permission set, whose name goes in `inferenceBedrockSsoRoleName` (**AWS SSO role name**, a string available since version 1.6259.0). It lets users run Claude in the account given by `inferenceBedrockSsoAccountId`. What it must allow depends on the service:

- **Bedrock:** `bedrock:InvokeModel*`
- **Claude Platform on AWS:** `aws-external-anthropic:CreateInference`, `sts:GetWebIdentityToken` and `sts:TagGetWebIdentityToken`

If the studio chooses the Bedrock Mantle provider, `inferenceBedrockSsoRoleName` is ignored, since Mantle authenticates with a bearer token and has no in-app AWS sign-in.